An IT administrator, Gareth, gets tickets from developers whose Claude Code suddenly refuses to save files outside their projects. None of them turned on any write restriction, and the trouble began after a change to the organization's deployed settings.

The behavior matches `permissions.blockWritesOutsideWorkingDirectories`, available in Claude Code v2.1.314 or later, which makes the `Write`, `Edit`, and `NotebookEdit` tools refuse paths outside the working directories. By default the key is unset, and such writes simply follow each developer's permission mode.

There is a second trigger besides setting the key to `true`. The block is also on while Claude Code can't read the `permissions` object in managed settings, the settings an organization deploys. Gareth should check whether the recent change left that object unreadable, because this condition alone activates the block even when nobody has set the key.